**Limits of `microsoftAuthDefaultAccount: enabled` (Claude Desktop on 3P)**

`microsoftAuthDefaultAccount`, a managed key of Claude Desktop on 3P (third-party deployments) since version 2.26454.0, connects Microsoft 365 with the signed-in Windows work account when it is `enabled`. The account picker still appears in some cases, such as a failed silent sign-in or a guest or personal account. Users also get the picker once they have disconnected Microsoft 365 on the device. Turning the key off signs nobody out.